**Q: Experienced with diff tools, new to this one. How precisely does `prefix_diff.py` point at what changed between two Claude API requests?**

Down to the character. Each `MISMATCH` carries an attribution line giving the site of the edit, the first changed character, and a before-and-after quote. Removed messages are identified by index and role:

```text
tools: lookup_order description changed at char 23: "...order by id." -> "...order by id. Today is 2026-09-02."
messages[1..2] removed (assistant, user)
```

The first line shows text appended to one tool's description, and the second shows an assistant turn and a user turn that vanished. Either can invalidate replayed `thinking` blocks on models with preserved thinking, such as Claude Haiku 5.5. Because these lines quote conversation content, the script's output is not safe to share.